**I'm new to the Claude Compliance API. If a teammate makes a new API key, where would I see it, and what does the record tell me?**

Query the activity feed, `GET /v1/compliance/activities`, for the type `platform_api_key_created`, which records that an API key was created:

```
GET /v1/compliance/activities?activity_types[]=platform_api_key_created
```

Each of these activities carries `api_key_id`, the tagged ID of the new key. Three optional fields can add detail. `principal_id` and `principal_type` describe the user or service account that an identity-linked key acts as, and `scope` says whether the key belongs to one workspace or to the whole organization. Write your code to cope when those three are missing or null. Admin API keys have their own creation type, `admin_api_key_created`.